**Slack's own identifiers for a channel under another workspace**

Two identifiers that Slack itself uses describe a channel under another workspace. The workspace the channel is in has a `workspace_id` beginning with `T` (the provider's documentation gives `T0123ABCD`), and the channel has a `channel_id` beginning with `C` or `G` (the documented example is `C0456EFGH`). The public beta Anthropic Terraform provider groups both in a read-only attribute named `slack`. That attribute belongs to the `slack_grid_channel` source in the `sources` schema of the `anthropic_beta_claude_tag_slack_workspace` resource:

```text
sources.instructions.slack_grid_channel.slack
sources.model.slack_grid_channel.slack
```